**Resuming a session that has mods**

Resuming a Claude Code session, whether interactively or with `claude -p`, can load the mods already in that session's mods folder, and Claude Code may not ask first. Mods are plugins whose functions run on events, and the mods folder is `~/.claude/dev-mods/` followed by the session's ID. Deleting a mod's directory keeps that mod from loading when you resume. Mods are created with Claude Code v2.1.287 or later.